Anthropic's returns-analysis skill, part of the anthropics/financial-services repository, attributes a private equity deal's returns to three drivers, each with its own formula:

```
Growth: (Exit EBITDA - Entry EBITDA) × Exit Multiple / Equity
Multiple: (Exit Multiple - Entry Multiple) × Entry EBITDA / Equity
Leverage: Debt paydown over hold period / Equity
```

The growth term is valued at the exit multiple, while the multiple term is applied to entry EBITDA. All three results are divided by equity.